How much a leaked credential could do depends on which of three it is in Anthropic's self-hosted sandbox demo built on NVIDIA OpenShell. The narrowest is the token inside each sandbox, issued for a single session. Wider is the environment key, kept on the host, which can claim any queued session in the environment and serve as its worker. The org credential (`ant auth login` or `ANTHROPIC_API_KEY`) creates sessions and runs `ant apply`, and `start.sh` removes it from the poller's environment. This split is the design of `managed-agents/self-hosted-sandboxes/openshell` in anthropics/claude-quickstarts.